A craft brewery's taproom inventory assistant reaches Claude through Claude Platform on AWS, and the company has an older retention arrangement with Anthropic. Its admin has a tested Amazon S3 bucket and is about to edit the existing workspace's settings by hand.

Which workspace to use depends on that arrangement. On Claude Platform on AWS, an organization with Legacy Zero Data Retention (ZDR) that sets up customer-owned storage in the Claude Console uses a new workspace. While creating it, the admin selects the **Enterprise Frontier Safeguards** card and the bucket. Enterprise Frontier Safeguards (EFS) is in beta, and its customer-owned storage keeps the workspace's Sealed Safety Data in the brewery's own cloud account.

Selecting the bucket ties it to the current Anthropic organization, a tie to treat as permanent, so the admin confirms the organization before starting.